**Naming the plugin-bundled MCP servers that Claude Desktop on 3P admits**

A plugin installed in Claude Desktop on third-party (3P) can bring MCP servers with it. An administrator who wants only specific plugin-bundled servers admitted writes URL patterns for those servers in a list, and an administrator who wants none admitted leaves that list empty. The key that takes this list of URL patterns is `allowedPluginMcpServers`.